**Can I show `stop_details.explanation` to users when Claude refuses?**

It seems handy: the Claude Messages API stream ends with `stop_reason` `"refusal"`, and `stop_details` has a readable sentence in it. I was going to render that string directly and skip writing my own copy.

**Answer:** Write your own message as well, because the string isn't guaranteed. In a streaming refusal, where a safety classifier stops a response as it streams, both `category` and `explanation` in `stop_details` can be `null`. Code that relies on `explanation` would then have nothing to display in place of the partial text. Keep a default ready, such as "This response was stopped. Try rephrasing your message." Detect the refusal from `stop_reason`, not from whether those two fields have values.